Artifacts that use Claude are artifacts, the designs, documents, and tools Claude makes beside a conversation, that call Claude directly and so act as small apps. People using one can ask questions, generate content, get coaching, play games, and solve problems, with Claude adapting to what they enter. The creator describes what they want, Claude writes the code, and the app runs on Anthropic's infrastructure. Everyone who uses it signs in with their Claude account and interacts with their own instance.